**We're sketching out an internal dashboard and I'm curious what organization analytics the Anthropic TypeScript SDK exposes. Can I fetch a single record by ID, or write anything back?**

The analytics resources are list-only. `client.organization.analytics` has seven sub-resources: `summaries`, `users`, `apps.chat.projects`, `connectors`, `plugins`, `skills` and `artifacts`. Every one of them offers a single method, `list({ ...params })`, so there is no retrieve-by-ID call and nothing that creates, updates or deletes.

```ts
const summaries = await client.organization.analytics.summaries.list({ ...params });
const skills = await client.organization.analytics.skills.list({ ...params });
```

Each `list` call is a GET request to a path under /v1/organizations/analytics/, and each returns its own page cursor type, such as `AnalyticsSkillActivitiesPageCursor` for skills.